# Diagnostic checklist: Default in Claude Code picks a model outside the allowlist

You set `availableModels` to limit model choice in Claude Code, but the **Default** option in the `/model` picker resolves to a model that isn't listed. The allowlist governs the models people name. With the default prefix matching of allowlist entries, **Default** can still land outside it. Work through these checks.

1. **Is `enforceAvailableModels` set to `true`?** It defaults to `false`, which leaves **Default** alone. The settings below limit named selections to Sonnet and Haiku models and point **Default** at the first of them that is available:

   ```json
   {
     "availableModels": ["sonnet", "haiku"],
     "enforceAvailableModels": true
   }
   ```

2. **Does the allowlist have entries?** When `availableModels` is empty or unset, `enforceAvailableModels` has no effect.

3. **Is Claude Code recent enough?** The key requires v2.1.175 or later.

4. **Does your organization deploy managed settings?** Any settings file can hold `enforceAvailableModels`. When managed settings of any kind are deployed, however, Claude Code reads it only from the managed source and ignores your other files, so the key has to be set there.

5. **Did someone try to block `default` instead?** The managed-only `deniedModels` blocklist (Claude Code v2.1.283 or later) ignores entries of `default`, `best` and `opusplan`. It needs a family alias or a model ID. `"opus"` blocks the whole Opus family, and `"claude-opus-5-5"` blocks Opus 5.5 under any spelling, dated and provider-specific IDs included. **Default** skips the models blocked this way.